**Policy for new workspaces** is found on the Data retention page of the Claude Console, at platform.claude.com/data-controls/retention. Select **Organization** at the top of that page, then look for the policy by name. The same location serves both for setting the policy the first time and for changing it later. The policy is an organization-wide part of Enterprise Frontier Safeguards, which is in beta on Claude Platform.